While reading sample emails that came with a writing plugin, a compliance-training startup's founder spots an 18% jump in win rate and a $12M quarter. He wonders whether those numbers could end up in his own outreach. They come from before-after-examples.md in the brand-voice-enforcement skill of Brand Voice, Tribe AI's plugin for Claude Cowork, and they describe a fictional B2B SaaS company used only for illustration.

The file gives Claude an explicit instruction on this point: "During enforcement, replace all specifics (data points, product names, metrics) with data from the user's actual brand guidelines and context." The examples demonstrate how generic content becomes on-brand output, so their style is the part to carry over. For the founder's emails, the statistics, product names and results are meant to come from his company's own guidelines and context.